Only companies that resolve and show a `status` of "Operating" are allowed to feed competitor expansion in a deal flow digest. The other bucket holds unresolved names and subsidiaries, which get another attempt using an alias or legal name from `references/sector-seeds.md`. A subsidiary is still noted as context, but no funding query is run for it. This two-bucket sorting of `get_info_from_identifiers` results is the seed triage in the funding-digest skill of the S&P Global plugin.